While reviewing quarter-end valuations, an internal auditor asks where TRES Finance gets its asset prices, whether any coin is priced differently from the rest, and which stablecoins are fixed to a fiat currency.

One query to the TRES MCP GraphQL API reads all three from the organization settings:

```graphql
query {
  admin {
    organizationSettings {
      pricingApiSource
      peggedStableCoinsToFiat { assetName currency }
      pricingApiSourcePerAsset { assetName pricingApiSource }
    }
  }
}
```

The tres-settings-management skill of the TRES Finance plugin for Claude Code uses this query for the question "What pricing source is configured?" and tells Claude to present three things: the default source from `pricingApiSource`, any per-asset overrides from `pricingApiSourcePerAsset`, and the pegged stablecoins from `peggedStableCoinsToFiat`, where each entry pairs an asset name with a currency.